**What does Claude Code do when a foreground command times out?**

*Q: I thought a timed-out command in Claude Code just gets killed. Mine seems to still be running?*

Claude Code can move a foreground command to the background when its timeout arrives. The result says so, for example:

```
Command did not complete within its 120s timeout and was moved to the background
```

The seconds reflect whichever timeout applied, and the message is followed by the task ID and the path of the file receiving the output.

If you want timed-out commands to stop, turn auto-backgrounding off:

```bash
export CLAUDE_CODE_DISABLE_BACKGROUND_TASKS=1
```

Running Claude Code in bare mode disables auto-backgrounding too, so a command reaching its timeout there also stops.